**Decision guide: setting up a Claude agent harness for multi-window work**

A harness is the software that runs Claude as an agent. These choices arise when a task outlasts one context window.

**One prompt or two?** Use two. The very first window gets a prompt for building a framework of tests and setup scripts. Subsequent windows get a prompt for iterating on a todo-list.

**Tests first or later?** Have Claude create tests before it starts the work, and have it track them in a structured format, which leads to better iteration over the long term. One pattern is a `tests.json` file whose `tests` array holds entries like `{ "id": 1, "name": "authentication_flow", "status": "passing" }`. The other statuses are `failing` and `not_started`, and the file carries `total`, `passing`, `failing` and `not_started` counts. A companion `progress.txt` records the session's work, the next step, and notes such as a warning not to remove tests.

**Compact or start fresh?** When a window is cleared, weigh a brand new window against compaction. The latest Claude models, such as Claude 4.6 and later, are extremely effective at discovering state from the local filesystem, which in some cases makes the fresh start preferable.

**Who checks the work?** On long autonomous runs Claude must verify correctness without constant human feedback. For UI work, the computer use tool, the browser use tool or a browser automation MCP server helps.

**Ask first or proceed?** On Claude Opus 4.6, an unguided agent might delete files, force-push or post to external services. To get confirmation, encourage local, reversible actions such as editing files and running tests, and require asking the user before anything hard to reverse, destructive or affecting shared systems.